**Sending a prompt with no startup latency**

To avoid waiting for process startup when a prompt arrives, the TypeScript Agent SDK can spawn and initialize the subprocess ahead of time with `startup()`. The prompt, a `string` or an `AsyncIterable<SDKUserMessage>`, then goes directly to the waiting process, and you get back a `Query`. Each pre-warmed handle serves a single `query()` call. The handle's type is `WarmQuery`:

```typescript
async function run(warm: WarmQuery, prompt: string) {
  for await (const message of warm.query(prompt)) {
    console.log(message);
  }
}
```